**Q: Sending works, I think, but I have no idea where incoming commands show up in my Zoom Video SDK Windows app. What am I supposed to hook into?**

Derive a class from `IZoomVideoSDKDelegate` and override two callbacks. `onCommandReceived(IZoomVideoSDKUser* sender, const zchar_t* strCmd)` delivers incoming commands, and `onCommandChannelConnectResult(bool isSuccess)` reports the result of the command channel's connection. The example in the Zoom plugin from Anthropic's knowledge-work-plugins repository forwards both to its `CommandHandler` helper class, held in `m_cmdHandler`:

```cpp
void onCommandReceived(IZoomVideoSDKUser* sender, const zchar_t* strCmd) override {
    m_cmdHandler->OnCommandReceived(sender, strCmd);
}

void onCommandChannelConnectResult(bool isSuccess) override {
    m_cmdHandler->OnConnectResult(isSuccess);
}
```

`CommandHandler::OnConnectResult` stores the result as its connected flag, `m_connected`, which `IsConnected()` returns.